Code that forces a tool call works on Claude Haiku 5.5 but needs a different approach on Claude Opus 5.5, Claude Sonnet 5.5 or Claude Fable 5.1, where a `tool_choice` of type `tool` or `any` returns a 400. A developer can tell Claude explicitly which tool to use, by name, while leaving the parameter at `tool_choice: {"type": "auto"}`. Another route changes the tool's own definition by adding `"strict": true` to it. A further route is the Claude API feature called structured outputs, which is set with `output_config.format`.